**Q: Zoom plugin for Claude, Linux transcription bot: which skills does it need?**

Three of them, according to the plugin's "Transcription Bot (Linux)" guide in anthropics/knowledge-work-plugins. The primary one is `meeting-sdk/linux`, which covers the headless meeting bot built on the Zoom Meeting SDK for Linux. The second is `zoom-rest-api`, used to get meeting details and OBF tokens, the tokens that let the bot join external meetings. The third is `zoom-oauth`, which handles generating the JWT token that authenticates the SDK. So `meeting-sdk/linux` covers the bot itself, and the other two skills deal with the tokens and meeting information that the bot depends on.